A summary that breaks off partway through may have run out of room: if the request to the Claude API set `max_tokens=1024` and the model hit that cap, a larger limit or streaming is the fix. The response confirms this case with `stop_reason: "max_tokens"`. Two other endings look different in the same field. A reply that Claude brought to its own natural close is marked `"end_turn"`, and one that was halted on reaching a custom stop sequence is marked `"stop_sequence"`.